**Checking telemetry destinations from a terminal with an API key**

With an API key in the `ANTHROPIC_API_KEY` environment variable, a single curl command against `api.anthropic.com` fetches an organization's telemetry destinations:

```bash
curl https://api.anthropic.com/v1/organizations/telemetry_destinations \
    -H 'anthropic-version: 2026-10-21' \
    -H "Authorization: Bearer $ANTHROPIC_API_KEY"
```

The key travels as a bearer token. You may drop the `anthropic-version` line, because this endpoint treats that header as optional. The Claude API operation being called is List Telemetry Destinations.